**What the Claude Code Analytics API reports**

The Claude Code Analytics API, also called the Claude Code Analytics Admin API, lets an organization read its Claude Code usage programmatically. It serves daily aggregated usage and productivity metrics from one endpoint, `/v1/organizations/usage_report/claude_code` on `https://api.anthropic.com`. Organizations use these numbers to analyze developer productivity and to build their own dashboards.

The metrics fall into three groups. The first describes development activity: sessions, lines of code added, lines of code removed, commits, and pull requests created using Claude Code. The second describes how tool actions were received, as acceptance and rejection rates for four Claude Code tools: Edit, MultiEdit, Write and NotebookEdit. The third covers spending, with token usage and estimated costs broken down by Claude model.

A team that wants to know how many pull requests came through Claude Code on a given day reads the first group. A team asking which model accounted for most of the estimated cost reads the third. The data can also be exported into executive dashboards and reports for management teams, and it supplies evidence for justifying and expanding Claude Code adoption inside a company.

Two other options frame where the API sits. The Claude Console has a basic Analytics dashboard for Claude Code, and Claude Code has an OpenTelemetry integration. The Claude Code Analytics API gives more detail than the dashboard while avoiding the complexity of the OpenTelemetry integration.